**Reaching artifacts directly while `bridge.claudeusercontent.com` stays on the proxy**

On a network where Claude Code can connect straight to the artifact host, artifact reads can skip a proxy that refuses them. The bypass has to cover that host alone, because organizations using IP allowlisting must still route `bridge.claudeusercontent.com` through the proxy, and an entry as wide as `.claudeusercontent.com` would take it off the proxy too. The setting that achieves the narrow bypass is `NO_PROXY`, with `.frame.claudeusercontent.com` added to it.